A bicycle shop's assistant has to check stock in the shop's own inventory database. The developer's first attempt scans the agent's replies for phrases such as "let me check stock" and then pastes the numbers back as a chat message.

Claude Managed Agents (beta) has a dedicated pair of events for this exchange. When the agent calls one of your custom tools, the session emits an `agent.custom_tool_use` event. If the call is allowed, your application responds with a `user.custom_tool_result` event, which is the response to that custom tool call.

For the shop, the inventory lookup becomes a custom tool. The backend watches for `agent.custom_tool_use`, queries the database and answers with `user.custom_tool_result`. The similarly named `user.tool_result` is a different event: it is only for sessions with `self_hosted` environments and supplies `agent_toolset` results.